**New to this, so bear with me. If I hook Claude up to RingCentral, can it help me write and answer messages, and does that include one-on-one chats as well as team ones? I assumed it covered both.**

You assumed correctly. With the RingCentral Chat plugin, you can draft, send and reply to messages directly from Claude, and this applies both to teams and to direct conversations in RingCentral Team Chat. The plugin's listing groups these abilities under "Messaging & Conversations." Keep in mind that the integration is in Beta, and the listing says its functionality may evolve with user feedback.